An online marketplace for used furniture wants Claude to draft listings from photos, but the photos live in different places. Some arrive as raw bytes from a seller's phone, some already have web addresses, and some were uploaded to Anthropic earlier. The developer wonders whether everything must first be converted to one form.

It doesn't have to be. The Messages API accepts three source types for an image, set in the `type` field of the image block's `source` object:

- `base64` carries the encoded image data inside the request, which suits the bytes from the phone.
- `url` points to the image's web address, which suits the hosted photos.
- `file` references an image uploaded through the Files API.

The marketplace can pick the type per photo. In every case the outer content block has `"type": "image"` and goes in the `content` array of a `user` message.